**`build_rank_fusion_pipeline`: hybrid search for a Claude Managed Agent**

`build_rank_fusion_pipeline(qvec, query, k=3)` takes a query vector and a text query and fuses the vector ranking and the full-text ranking into one result set. This Python builder from the Claude Cookbook's MongoDB Atlas example for Claude Managed Agents uses the `$rankFusion` stage, which requires MongoDB 8.0 or later. The server runs both input pipelines and combines them by reciprocal rank. Below, `query_doc` is a stored pending transaction.

```python
qvec, query = query_doc["embedding"], "structuring: cash deposit just under the threshold"
hits = list(coll.aggregate(build_rank_fusion_pipeline(qvec, query, k=3)))
```